# Checklist: moving a workload from Legacy ZDR to EFS

Use this list when a workload runs in a Legacy ZDR (Zero Data Retention) workspace and you plan to move it to Enterprise Frontier Safeguards (EFS). EFS is in beta and provides ZDR for eligible organizations, with Sealed Safety Data written to storage that they own.

1. **Check which models the workload calls.** A Legacy ZDR workspace can use a model that requires data retention only when Anthropic has authorized your organization to use that model under Legacy ZDR. Requests to the model fail without that authorization. An EFS workspace is one place to send them. A workspace on Anthropic-managed storage is the other, but there Anthropic stores encrypted copies of prompts and responses.
2. **Identify your platform.** On Claude Platform, you turn EFS on for one workspace at a time. With Legacy ZDR on Claude Platform on AWS or on Claude Models on Google Cloud (Anthropic managed), create a new workspace and select **Enterprise Frontier Safeguards** while creating it.
3. **Expect other workspaces to stay as they are.** Enabling EFS in one Claude Platform workspace changes no other workspace, including those on Legacy ZDR.
4. **Note when the configuration takes effect.** EFS applies from that moment onward. Data written before it remains in its original location until it expires.
5. **Confirm your Cyber Verification Program plans.** The program works with EFS on some platforms, so verify that yours is one of them. Using it with Legacy ZDR requires a data retention exemption that covers the program.